Is it necessary to measure the input first in order to ask the Claude API for the most tokens possible? A change on September 29, 2025 removed that need. Anthropic introduced a new stop reason that day which allowed a request for the maximum possible tokens to be made with no calculation of input size. The stop reason's name is `model_context_window_exceeded`.